# Glossary: Terms in a Raw Claude API Stream

The entries below describe what arrives when a program streams from the Claude API over plain HTTP, with no SDK in between.

**Server-Sent Events (SSE).** This is the format of the streamed response. Each event takes two lines: an `event:` line with a name and a `data:` line with JSON. The JSON repeats the name in its `type` field, so the two always agree:

```
event: message_stop
data: {"type":"message_stop"}
```

**`message_start`.** The first event of the stream has this name. It wraps a `message` object that holds the message's `id`, which begins with `msg_`, and `"type":"message"`. Two `type` values therefore appear in one line: the outer names the event, and the inner describes the object.

```
event: message_start
data: {"type":"message_start","message":{"id":"msg_...","type":"message",...}}
```

**Content block.** A block is one unit of the reply's content, such as a piece of text. Three events describe it: `content_block_start`, `content_block_delta` and `content_block_stop`.

**`content_block_start`.** This event announces a block. For text, it carries `"content_block":{"type":"text","text":""}`. The `text` value is an empty string, because the words have yet to be sent.

**`text_delta`.** A fragment of text has this delta type. It travels inside a `content_block_delta` event, as in `"delta":{"type":"text_delta","text":"Hello"}`.

**`index`.** All three content block events include this field, which says which block the event concerns. A simple reply made of one text block uses `0` throughout.

**`content_block_stop`.** The event that closes a block has just two fields, `type` and `index`, and contains no text:

```
event: content_block_stop
data: {"type":"content_block_stop","index":0}
```